**My Claude Code policy test throws on the very first `$.tool.call`, before any assertion runs. Is the test kit broken?**

Probably not; that is where a refusal shows up. The `claude-code/testing` kit loads every mod at the test's first call on `$`, the object your test uses to fire events. That includes your policy mod and any inline mods in the `plugins` option.

If your policy mod stops one of them, this first call throws. Read the error message to confirm: it names both mods, the one that was stopped and the one that stopped it. With the `acme-guard` example and an inline mod called `runner`, the message starts with `runner:` and goes on to name `acme-guard`. When a refusal is the outcome you expect, catch the error from that first call and assert on its message.